The shortest form of the prebuilt toolset entry in Claude Managed Agents contains only its type:

```json
{ "type": "agent_toolset_20260401" }
```

Written this way, it enables every one of the eight built-in tools, and `web_fetch` and `web_search` are among them. The environment's `networking` setting does not necessarily hold them back: `limited` is the only choice that restricts those two web tools. Listing both in `configs` with `enabled: false` starts the agent with them off.